An engineer tracing a renewal-alert run wants to know where the dates get computed and which component creates the output file, so that he can check each one's permissions.

The Renewal Watcher template in anthropics/claude-for-legal splits these jobs across two tiers, neither of which touches untrusted documents. The `deadline-calculator` / orchestrator tier has `Read`, `Grep`, `Glob` and `Agent` tools and no connectors. `deadline-calculator` is pure computation over two inputs: the JSON returned by `repo-reader`, the worker that reads the contracts, and the playbook configuration on disk. It has no MCP access and no web access.

Writing belongs to `alert-writer`, the Write-holder, which has `Read`, `Write` and `Edit` and no connectors. It produces the report at `./out/renewal-alerts-<YYYY-MM-DD>.md` and emits a `handoff_request`, a message asking for the alert to be delivered through Slack.